**When Slack alone decides how Claude Tag participates**

In certain Slack channels, the choice that people make in Slack is what governs how Claude responds, and the Claude Tag API (beta, Claude Enterprise only) has no stored value to offer in its place. A channel stored under an Enterprise Grid's ID can be one of them. The limit covers every mode, whether `automatic`, `mention_only`, `always_awake` or `thread`, because these channels are unable to store the `reply_mode` setting at all.